Windsor.ai for Finance is a Claude plugin that answers questions about a business's finances. According to its marketplace listing, a user can ask about revenue, refunds, fees and payouts, about MRR (monthly recurring revenue) and churn, about unpaid and overdue invoices, and about expenses broken down by category.